Get Chat Project Usage only includes projects that had chat activity between `starting_date` and `ending_date` (Java, PHP: `startingDate`, `endingDate`; C#, Go: `StartingDate`, `EndingDate`). That can explain a missing name for a `claude_proj_` ID from Claude Platform's Usage and Cost Analytics API (beta header `analytics-usage-cost-2026-08-24`). Widening the range can return the name, provided that the project had chat activity outside the original dates. The earliest possible start is January 1, 2026.